**I just want to check whether one particular Slack channel is set up for Claude Tag. Do I really have to page through the whole list?**

You don't. The List Slack Channels endpoint in the Claude API's beta Claude Tag organization API doubles as a single-channel lookup. Send the optional `slack_channel_id` parameter alongside the required `slack_workspace_id`:

```
GET /v1/organizations/claude_tag/slack_channels?slack_workspace_id=T0123ABCD&slack_channel_id=C0456EFGH
```

Both values are Slack's identifiers. If the channel is set up, the `data` array in the response contains that one channel and nothing else. If it is not set up, `data` comes back empty. In this mode the pagination parameters `limit` and `page` are ignored, so there is no reason to send them.